New code that wants a raw response's body in chunks, or decoded as JSON, can skip the underlying HTTP object in the `anthropic` Python SDK 1.x. The result of `.with_raw_response` now carries those helpers itself. A sync `APIResponse` offers `r.json()`, `r.iter_bytes()`, `r.iter_text()` and `r.iter_lines()`. An `AsyncAPIResponse` offers the same names, with `await r.json()` for JSON and `async for` for the iterators:

```python
r = await client.messages.with_raw_response.create(...)
async for chunk in r.iter_bytes():
    ...
```

Switching older code over is optional, because 0.x-style access through `r.http_response` keeps working.